A managing partner at a mid-sized consulting firm is deciding whether to build a team around Anthropic's AI. Her board asks what backing Anthropic gives to outside firms that do this.

The relevant structure is the Claude Partner Network. Anthropic said it built the network for two purposes: to help any partner build a Claude practice, and to assist customers in finding qualified partners to bring Claude into their businesses. The first purpose concerns firms like hers, and the second concerns the clients who might hire them.

On funding, Anthropic said in its reseller program announcement that it has committed $100 million to support three things: partner training, dedicated technical support and shared marketing. She can give the board that figure as Anthropic's stated commitment, along with the three areas it covers.